Tier 5 of the Claude for Manufacturing plugin's access ladder is a Zapier or iPaaS (integration platform as a service) bridge. It applies when a system has no reachable API but does have a Zapier, Make or Workato integration. The bridge is fast to stand up and suits event-driven pushes such as "a work order was created" or "a quality hold was raised." It is the wrong tool for bulk history, which belongs at Tier 7, the scheduled export contract. The customer also pays per record, forever, for something a nightly export would do for free.